# Questions a new engineer asks about Idira SWA and the Claude API

**What is SWA?**
Secure Workload Access (SWA) belongs to Secrets Manager, a product of Idira (formerly CyberArk), and is its implementation of SPIFFE. SWA assigns your workload a SPIFFE ID and issues a JWT-SVID (SPIFFE Verifiable Identity Document). A JWT-SVID is a short-lived JSON Web Token with that ID inside it.

**How does that identity reach Claude?**
The workload trades its JWT-SVID for an Anthropic access token through Workload Identity Federation (WIF), and calls the Claude API with that access token.

**Is this limited to Kubernetes?**
No. Kubernetes pods, virtual machines and bare-metal hosts all work, as long as the SWA Agent runs there.

**What has to exist before I start?**
On the Idira side, you need a trust domain containing a node group that assigns your workload its SPIFFE ID, and the SWA Agent running on the workload's host. In the Claude Console, you need permission to create service accounts, federation issuers and federation rules.

**Who fetches the JWT-SVID?**
There are two options. In the file-based setup, the tool spiffe-helper gets the JWT-SVID from the SWA Agent, saves it to a file and replaces it before expiry, and the Anthropic SDK reads that file. The alternative is a token provider, which fetches the JWT-SVID in your own code.

**Is the file sensitive?**
Yes. Any process able to read it can call the Claude API as your workload, so only the workload should have read access.